**The example dev container in the claude-code repository**

The example dev container is a starting configuration that the claude-code repository publishes for running Claude Code in an editor-managed Docker container. It includes an iptables firewall with a default-deny policy, so network traffic is blocked unless the allowlist permits it. To use it, copy it into your own repository and adjust three things to fit your environment: the firewall allowlist, the base image, and the pinned Claude Code version.